**Who builds with Replit Agent 4: five profiles**

Agent 4 is the Claude-powered AI agent on Replit's software creation platform. Anthropic's case study of Replit describes a user base that extends well beyond traditional developers.

**Business teams.** Marketing teams use Replit to build custom analytics dashboards, and sales operations teams create CRM integrations.

**People who build agents.** Replit created a meta-agent, meaning an agent that builds other AI agents and automations from natural-language descriptions. A user of Agent 4 describes a workflow in plain English and receives a working result, such as a Slack bot that queries GitHub or a daily digest that pulls tasks from Linear.

**Company teams shipping internal tools.** Teams from Zillow to Duolingo deploy Agent 4 for this purpose. Amjad Masad, CEO and co-founder of Replit, said, "What previously required weeks of developer time now happens in a single afternoon." He added that AllFly rebuilt its entire application in days.

**A developer who started on a phone.** One developer in India made their first applications entirely from a phone using Agent 4. That work earned enough to buy a laptop, and the developer now builds enterprise systems on Replit.

**A power user.** Another user built a business operating system in a single Agent 4 session. Over roughly 400 minutes of autonomous runtime, the agent generated more than 36,000 lines of production-ready code, integrating eight admin systems with eight client portal systems.